**Okay, my loop over the tool runner finished and all my tools ran, but where did Claude's final reply go? Do I have to save every message in a list to get it?**

You don't need a list. After `for message in runner:` ends, the `message` variable still holds the last message yielded, so you can read the text of its last content item. The Claude Cookbook tutorial on automatic context compaction (November 24, 2025) does this with the Anthropic Python SDK, where `runner` is returned by the beta method `client.beta.messages.tool_runner(...)`:

```python
for message in runner:
    pass  # per-turn logging can go here

print(message.content[-1].text)
```

In the tutorial's run on `claude-sonnet-4-6`, that line printed Claude's closing summary of the 5 support tickets it had processed.